**The error forwarding check for Claude Desktop on 3P gateways**

The error forwarding check tests whether an LLM gateway for Claude Desktop on 3P (third-party) relays provider rejections intact. Send an oversized request through the gateway. Then confirm that the client receives the provider's status code and the provider's error body. Passing this check matters because a session whose compaction is triggered by the provider's too-long error compacts and retries only when that error arrives unchanged.